Dispatchers at a freight brokerage copy shipment records out of the company's tracking system and paste them into Claude every morning. By noon the pasted numbers are stale. Teo, the in-house developer, wants Claude to look the records up in the system itself.

This is the case for an MCP connector, the piece of a Claude plugin to include whenever Claude needs to reach a developer's product or data. A plugin is a package that people add to Claude once. The connector inside it points at an MCP server, and building and hosting that server is the developer's job.

Teo therefore has two tasks. He implements and hosts an MCP server in front of the tracking system, including authentication for Claude's clients. He also references that server when he lays out the plugin's folder and manifest.